**`--start-dir`**

With `--start-dir <owner>/<repo>=<folder>`, the Claude Code self-hosted runner has Claude start work in `<folder>` when `<owner>/<repo>` is the session's first repository. Settings, hooks and MCP servers load as they do without the flag. It is unset by default, repeatable, and requires Claude Code v2.1.330 or later. The variable `SELF_HOSTED_RUNNER_START_DIR` takes comma-separated entries. Self-hosted environments, where this runner executes cloud sessions on your hosts, are in public beta on Team and Enterprise plans.

```
--start-dir acme/web=services/api
```